A software architect evaluating claims tools asks a pointed question: which parts of the pipeline are plain code, and which parts are written by a model?

The workflow of the fraud-detection skill in Anthropic's anthropics/healthcare repository has three stages: Detect, Adjudicate and Synthesize. Detect is plain code. It runs the deterministic sweep `scripts/screen.js` with zero model involvement and writes `referrals.detect.json` into the run directory. Adjudicate follows, handling the findings that require judgment. Synthesize comes last and uses one agent per provider to write the investigator narrative. That stage also performs novel-lead discovery, a search for new leads, with adversarial verification. The architect can inspect `referrals.detect.json` to see what the model-free sweep found on its own, and read the per-provider narratives knowing they came from agents in Synthesize.